A data engineer named Lucía runs Claude Code inside WSL and finds that the restrictions her IT department set on the Windows side aren't applied. In native Windows on the same laptop, they work.

This is the default behavior of the Claude Code managed setting `wslInheritsWindowsSettings`. It is a Boolean that defaults to `false`, and in that state WSL reads only `/etc/claude-code`. On native Windows the key has no effect either way.

If her IT department sets it to `true` in an admin-controlled Windows source, meaning HKLM or a managed settings file or drop-in under `C:\Program Files\ClaudeCode\`, Claude Code on WSL reads managed settings from the Windows policy chain. The Linux-side files then become a fallback: `/etc/claude-code/managed-settings.json` and the files in `/etc/claude-code/managed-settings.d/` are read only when no Windows admin document is present.